Keeping no change at all is a possible outcome when cost search is automated. It happened to Anthropic on tau2-bench retail, in a test on earlier models that started from the lower-cost model at default effort. The other test moved from Claude Opus 5 to Claude Sonnet 5 at `low` effort and cost 61% less within 2 points, but narrowly: a fraction of a task kept it inside the preset pass-rate band, and it missed the search's own stricter floor. Expect results of either kind from `/claude-api hillclimb`, the Claude API skill's search in Claude Code.